Ms. Haddad spends her evenings rewriting AI-drafted assignments. They sound like someone else wrote them, and they ask less of students than she normally does. She has tried adding adjectives such as "challenging" to her prompts without much change.

Claude Academy's "AI Fluency for K-12 Educators" course advises uploading past materials. A teacher's unit plans, rubrics or strong examples help AI match that teacher's voice and rigor, which are the two things missing from Ms. Haddad's drafts.

Before requesting the next chemistry assignment, she gathers last term's unit plan, the rubric she grades lab write-ups with, and one assignment she considers among her best. She uploads them to the AI tool along with her request and asks for the new assignment to match their tone and level of demand.